Your fellow admins may see a cloud account as not linked even though you've started linking it in the Verification Portal for Claude Platform. That's expected: before a successful verification, the attempt exists nowhere but in the browser you used. On your **Linked accounts** page, the account shows one of two unlinked statuses. Click **Continue verification** if it reads **Waiting for verification**, or **Retry verification** if it reads **Verification failed**.